All outbound traffic at Fatima's company leaves through a forward proxy that she administers. A colleague is putting the Claude Code sign-in server behind it and tells her that the server filters dangerous destinations itself.

With proxy-only egress in Claude apps gateway, that job becomes hers. Normally the gateway's server-side request forgery (SSRF) guard checks resolved addresses and blocks link-local and cloud-metadata addresses, plus loopback and `0.0.0.0` by default. Under proxy-only egress, the gateway sends hostnames to the forward proxy, the address check moves there, and the proxy's allowlist must refuse the blocked destinations.

The same shift happens when the gateway connects to the identity provider (IdP) by hostname. The check moves to the forward proxy for the IdP requests it carries, and the proxy must refuse the blocked destinations for those too. Fatima should review her allowlist for both cases.